**Claude Tag scheduled follow-ups on repositories**

Scheduled follow-ups on repositories in Claude Tag, such as asking `@Claude` in Slack to check a pull request every weekday, run over the channel's GitHub code connection. It is the same connection that code approvals require. Once a channel has that GitHub connection, there is nothing extra to set up for recurring repository follow-ups.